After writing her first guard for shell commands that skills run on load, Nadia, a student, can't tell whether it is working.

Claude Code's terminal reports the result when she types a skill's name. With a `PreSkillShellCommand` hook (v2.1.332 or later), a `Not run in /<name>` line means the hook blocked an injected command. A `Ran anyway in /<name>` line means the command ran after its hook failed or timed out.

On macOS or Linux she can test a hook that blocks `rm -rf` by creating `.claude/skills/hook-test/SKILL.md` with the single line `` !`echo 'rm -rf'` ``, which deletes nothing, and typing `/hook-test`. A script giving the reason "Destructive command blocked by hook" produces:

```
Not run in /hook-test: echo 'rm -rf' (blocked by hook: Destructive command blocked by hook)
```

If she sees `Ran anyway`, she fixes the script and sets `onFailure: "block"`.